Joe Stych, Zapier's Head of Product Marketing, told Anthropic that Claude Cowork lets him query the company's product database, write messaging docs, and build landing pages in the same session. By his account, that work used to mean coordinating across three different teams. He also delegates first-draft homepage concepting to Cowork, which lets him share multiple positioning directions with leadership in minutes instead of days. Previously, he said, design handoffs were needed before anyone could even evaluate a direction.